A developer running an agent for an e-commerce storefront wants a clickable link in the logs for each run, so teammates can go straight to it when something looks odd.

Each Claude Managed Agents (beta) session, meaning one run of an agent, has a trace at `https://platform.claude.com/workspaces/default/agents/sessions/<session ID>`. In Go, the link can be built from the object that `client.Beta.Sessions.New` returns:

```go
fmt.Printf("Trace: https://platform.claude.com/workspaces/default/agents/sessions/%s\n", session.ID)
```

The `default` segment of that address holds only when the API key belongs to the Default workspace. For a key from any other workspace, `default` must be swapped for that workspace's ID. The storefront team keeps its key in a separate workspace, so the developer puts that workspace ID in the URL and leaves the rest of the path unchanged.